**Human Design: a plugin for interface design**

Human Design is a plugin listed in the Claude plugin marketplace at claude.com/marketplace/plugins/human-design. Its listing states the aim in one line: "Interfaces that look made by a person for the product, not generated." The contrast in that line is between an interface shaped for one particular product and an interface that reads as generated output.

The listing names six things that the plugin provides toward that aim. Two concern how a project looks: a design identity for each project, and colour that fits the business domain. A third is coverage of every interaction state. A fourth is the use of real photographs. The fifth, scroll motion, comes with a condition attached, since the listing describes it as motion "that costs no speed or SEO" (SEO stands for search engine optimisation). The sixth is a measuring step, in which Chrome renders measure the result. All six are the listing's own claims about the plugin.

The stated scope runs across six kinds of target: sites, web apps, desktop, iOS, Android and stores. Human Design is therefore presented as a plugin for more than web pages, with two mobile platforms named explicitly alongside desktop and online stores.